Workload authorization grant (WAG) setup in Claude Managed Agents, a by-request Claude API beta, takes five steps. First, create a vault to hold the credential, shown here with the Python SDK:

```python
vault = client.beta.vaults.create(display_name="Service accounts")
print(vault.id)
```

Second, use that ID to add a credential of type `wag`. Third, copy the issuer URL, which identifies your organization, from the response. Fourth, register the issuer with the MCP server's authorization server. Fifth, reference the vault at session creation, as you would any other vault.